**Reading a restricted `multiagent` block field by field**

The JSON below belongs to an agent definition in Claude Managed Agents (beta, header `managed-agents-2026-04-01`). Its type, `multiagent_20261001`, is unavailable on Amazon Bedrock, where only `coordinator` is accepted. The block confines the agent to helpers that were named in advance.

```json
{
  "multiagent": {
    "type": "multiagent_20261001",
    "subagents": {
      "type": "enabled",
      "inline_agents": { "type": "disabled" },
      "predefined_agents": ["agent_01J8XkN5uT3vHpLqRfWdY2", { "type": "self" }]
    },
    "workflows": {
      "type": "enabled",
      "inline_agents": { "type": "disabled" },
      "predefined_agents": [
        { "type": "agent", "id": "agent_01Lm4cV8yQ2tNs7XbKdR5h", "version": 2 }
      ]
    }
  }
}
```

**`inline_agents`.** Inline agents are unsaved helpers defined while work is handed out. Setting the field to `{"type": "disabled"}` forbids them, and you can do that under `subagents`, under `workflows`, or under both as shown. Each setting that forbids them must list one agent or more, because an empty list fails the request with a 400 error. For an update, the server evaluates the settings that result from the update.

**The bare string.** `"agent_01J8XkN5uT3vHpLqRfWdY2"` abbreviates `{"type": "agent", "id": "agent_01J8XkN5uT3vHpLqRfWdY2"}`. It carries no `version`, so the reference is fixed to that agent's latest version at the time the listing agent is created, or at the time an update sends the list.

**`{ "type": "self" }`.** This entry permits delegation to copies of the agent being defined.

**`"version": 2`.** An explicit version pins exactly that version, so workflows (background programs that run many agents) use version 2 of `agent_01Lm4cV8yQ2tNs7XbKdR5h`.

**The two `predefined_agents` arrays.** They are independent, and each is empty unless you fill it. Naming an agent under `subagents` does not add it under `workflows`, and the reverse holds too. Both arrays accept the same entry forms and follow the same rules.